**Does the batch discount on Claude Sonnet 5.6 cover output tokens?**

*Most of my spend is generated text, since I'm producing thousands of product descriptions from short prompts. Is the Batch API discount just for input?*

Output is discounted as well. Requests to Claude Sonnet 5.6 through the Batch API are 50% off on both input and output tokens. The base prices of $2 per million input tokens and $10 per million output tokens become $1 and $5.

For an output-heavy job like yours, most of the saving comes from the output side. A run with 1 million input tokens and 8 million output tokens costs $82 at base price ($2 plus $80) and $41 as a batch ($1 plus $40).